**Q: The Fantastical plugin for Claude only has tools for looking things up, right? Nothing that changes my calendar?**

No, it can change things as well. The Fantastical plugin in the Claude marketplace, which works with Fantastical for Mac, provides five tools, meaning named operations that Claude can call:

- `queryCalendars`
- `queryCalendarItems`
- `createCalendarItem`
- `deleteCalendarItem`
- `modifyCalendarItem`

Only the first two are query tools. The remaining three are named for creating, deleting and modifying a calendar item. This matches the plugin's marketplace description, which says that it reads events and tasks, creates new items, makes basic edits, and deletes items from Fantastical for Mac.